**Request signing and Generate secret in Inference hooks**

**Request signing** is the area of the Claude Enterprise Inference hooks settings that holds the **Generate secret** button. Normally the webhook signing secret is generated when an endpoint is first saved, and it is revealed a single time. The AI security server uses it to verify the signature on each request, connection tests included. An organization that has no secret gets "Signing secret required" from **Test connection**, and **Generate secret** resolves that. An existing secret can't be viewed again; rotation is the only option.